Diagnosis codes and procedure codes are handled by separate skills in Claude for Healthcare, the plugin in the anthropics/healthcare GitHub repository. For CPT and HCPCS Level II procedure codes drawn from clinical documentation, the skill is procedure-coding. For billable ICD-10-CM diagnosis codes taken from a clinical note, it is icd10-cm. Both follow the way a professional coder builds the claim.